Microsoft Ads by Markifact is a plugin in the Claude marketplace, made by the developer Markifact. Its stated job is to let a user create, manage and report on Microsoft Ads from inside Claude. Microsoft Ads is also known as Bing Ads, and the plugin's listing uses both names. In the marketplace, the plugin is filed under two categories, Marketing and APIs.